**What should I be testing for on the liabilities side? I'm using the audit-support skill from Anthropic's finance plugin and want to know how payables differ from accruals.**

The skill assigns three key assertions to each of these account types, and two of them overlap. Accounts payable carries completeness, accuracy and existence. Accrued liabilities carries completeness, valuation and accuracy. Completeness and accuracy therefore apply to both, while existence appears only for payables and valuation only for accruals. In the skill's SOX 404 methodology, these assertions are identified during scoping, and a control's design is later judged on whether it can prevent or detect a material misstatement in the relevant assertion.